A customer writes in about a late parcel, then follows up a minute later without repeating the order number. Marcus, who is coding the shop's assistant in Python, wants the second message understood in light of the first, and he plans to add order-lookup tools afterwards.

A message thread (beta) in the Anthropic Python SDK holds the conversation on the server. Marcus sets the model, token limit and system prompt once, then calls `thread.send()` for each turn.

```python
thread = client.beta.messages.thread(
    model="claude-sonnet-5-6",
    max_tokens=1024,
    system="You are a support agent for Acme.",
)

first = thread.send({"role": "user", "content": "My order #4821 hasn't arrived."})
second = thread.send({"role": "user", "content": "It's been two weeks."})
```

The second call passes only the new message. When tools come in, `thread.tool_runner()` runs the tool loop over this same thread.